The operations manager of a wealth management firm has been asked to list exactly what advisors would get from the Zocks Advisor Intelligence plugin in the Claude marketplace. He needs the names of the skills as they appear.

There are seven:

- `client-attrition-risk` ranks households that have gone silent.
- `client-behavioral-profile` gives a temperature check and a full profile.
- `client-journey` builds a dossier for one household.
- `held-away-radar` ranks held-away asset opportunities.
- `household-review-pack` prepares an annual or semi-annual review.
- `next-best-action` names the one highest-value next action.
- `tax-opportunity-scan` maps tax opportunities across two horizons.

His list should carry one condition that applies to all seven: each skill requires the Zocks MCP connection, the link between Claude and Zocks, and refuses to run without it. Transcript uploads and other connectors do not substitute.